The environment variable `ANTHROPIC_API_KEY` can override an access token on Admin API calls. When the key and a token are both set, the SDK and the `ant` CLI send the key. A sensitive action in a Claude Console organization, such as changing a member's role, is refused for API keys by default, so the response is a 403 with `api_key_sensitive_actions_disabled` even though a token is available. Clearing the variable lets the request go out with the token:

```bash
unset ANTHROPIC_API_KEY
```